Clinical Trial Forecast is a skill published in Anthropic's `anthropics/life-sciences` GitHub repository. It estimates the probability that a registered clinical trial meets its goal. The user supplies Claude with three inputs: the trial's NCT id (its ClinicalTrials.gov identifier), a question, and a folder of source files. Claude returns three outputs: a probability of success, a cited report, and the simulation model that produced the number. The skill runs in Claude Science.